**Code review: an `agent.md` adapted from the Claude Managed Agents Field monitor template**

A teammate retyped the frontmatter of the Field monitor agent definition from memory. In Claude Managed Agents, `agent.md` keeps configuration in YAML frontmatter and puts the agent's instructions in the markdown body underneath. The submitted draft included this:

```yaml
model: claude-opus-5-6
mcp_servers:
  - name: notion
    type: url
    url: https://mcp.notion.com/mcp
tools:
  - type: mcp_toolset
    mcp_server_name: notion-server
```

**Comment 1: model shape.** The template nests two fields under `model:`, namely `id: claude-opus-5-6` and `effort: low`. The draft flattened this to one line and dropped the effort setting.

**Comment 2: server name mismatch.** The `mcp_servers` entry is right: name `notion`, type `url`, and the address `https://mcp.notion.com/mcp`. The toolset, however, refers to `notion-server`, which nothing declares. In the template `mcp_server_name` repeats the declared name, `notion`.

**Comment 3: missing toolset.** Field monitor lists two tools entries, and `agent_toolset_20260401` is absent from the draft.

**Comment 4: missing tag.** The original marks the agent with `template: field-monitor` under `metadata`.

These keys, restored to match the template, read:

```yaml
model:
  id: claude-opus-5-6
  effort: low
mcp_servers:
  - name: notion
    type: url
    url: https://mcp.notion.com/mcp
tools:
  - type: agent_toolset_20260401
  - type: mcp_toolset
    mcp_server_name: notion
metadata:
  template: field-monitor
```

The complete frontmatter also needs `name` and `description` above these keys, which brings the count to six.